**Each customer brings their own login details**

Ingrid's company sells warehouse software in which every customer runs a separate authorization server, and none of those servers supports automatic client registration or client metadata documents. She wants customers to type in their own details when they connect her remote MCP server to Claude.

Claude has an authentication type for this: `custom_connection`, where a custom URL or OAuth client credentials are entered at connection time. It isn't supported by default, so Ingrid has to contact `mcp-review@anthropic.com` to get it.

`custom_connection` works with a Universal URL or a URL pattern, and it doesn't work with Multiple URLs. For a URL pattern it is the third choice, after Client ID Metadata Document (CIMD) and Dynamic Client Registration (DCR), and it is meant for customers whose authorization servers support neither of those.